A small agency has five client projects queued, each feeding search results to Claude: a contract finder, an earnings-report explorer, a repository search for a coding agent, a cooking-video library, and a tool that retrieves both passages and whole reports. The lead planned to use one all-purpose model everywhere.

Embeddings, the vectors that make search by meaning possible, come from a third party because Anthropic has no embedding model. Voyage AI by MongoDB, one such provider, has a specialized model for each of these cases:

- Contracts and other legal tasks: `voyage-law-2`
- Earnings reports and other finance tasks: `voyage-finance-2`
- Code retrieval and agentic coding: `voyage-code-4`
- Text, images and video: `voyage-multimodal-3.5`
- Chunk-level and document-level retrieval: `voyage-context-4`

The rationale for domain models is that more domain-specific training data generally produces better in-domain embeddings.